**Looking up one change in a memory's history on Amazon Bedrock**

A developer using the beta Claude API on Amazon Bedrock may need to inspect one particular change to a memory kept in a memory store. Each change is recorded as a memory version, and a single version can be fetched by sending a GET request that names both the store and the version:

```
GET /anthropic/v1/memory_stores/{memory_store_id}/memory_versions/{memory_version_id}
```

That operation is called Retrieve a Memory Version. Its response is the requested version, which describes the change and identifies who made it.